The Configure link appears in the footer that ends every Slack reply from Claude Tag, Claude working in a team's Slack. Outside channels shared across Slack Enterprise Grid, the link opens a page for that channel. Anyone in the channel who is also in the Claude organization can adjust Claude Tag's behavior there, using two levers: the `How Claude participates` choice and `Channel instructions`. If `Channel member edits` is set to `Block`, the page is read-only for members.